**Q: Why do people write `body=$(python3 gen.py) && ant ...` in two steps? Seems roundabout to a beginner like me.**

Each half solves a problem. Capturing into `body` lets the generator finish before Anthropic's `ant` CLI (the Claude API's command-line client) starts; `ant` waits only up to 10 ms for stdin, so a direct pipe can be missed. The `&&` keeps `ant` from running if `gen.py` fails. The here-string, supported in bash and zsh, then delivers the finished text:

```sh
body=$(python3 gen.py) && ant ... <<<"$body"
```

One limit applies: a here-string can put the body in a temp file. When a required field holds a secret, such as `auth` on `beta:vaults:credentials create`, send it with `printf '%s' "$body" | ant ...` instead.